The direct-application exception covers a company that Anthropic told its end customers (the company's own customers) apply to Anthropic directly for zero data retention (ZDR) on Claude. Such a company follows "Let end customers apply for zero data retention" instead of the standard process for offering ZDR. On Amazon Bedrock, these end customers are eligible only after Anthropic approves them, so the company sends each one an enrollment link and checks for approval in place of checking eligibility itself.